A Pro, Max, or Ultra plan, use in the US, and a US payment method are the conditions that the Claude changelog of October 21, 2026 set for one beta payment feature. Users who meet them can have purchases they approve paid through Link, which is Stripe's digital wallet. The feature is Link in Claude Duet.